`compaction` and `context_management` give the Claude Messages API two compaction methods that treat async tools differently. The `compaction` parameter belongs to compaction on demand. It's rejected with the 400 error `` `compaction` cannot be used with a running or late `tool_result` `` whenever `messages` have a running or late result, even after every call has ended. Compaction at a token threshold is a `context_management` edit and works with async tools, except that the API rejects it if `messages` already contain a `compaction` block that compaction on demand returned.